# Stopping Claude's output at custom text in a batch request

A response in the Claude Message Batches API normally ends when the model has naturally completed its turn, and its `stop_reason` then reads `"end_turn"`. A `stop_reason` of `"stop_sequence"` means something different: the model encountered one of the developer's custom strings, and the response's `stop_sequence` value shows which one matched. Those custom strings are listed in the optional `stop_sequences` array in the request's `params`, for example `"stop_sequences": ["###", "DONE"]`.